The person who handles software purchasing at a registered investment adviser has been told that the firm's advisors want to use Claude for meeting prep and follow-up. Her task is to pick a plan, and she would like to know whether Anthropic suggests a particular one for a firm like hers.

It does. For registered investment advisers using Claude for Financial Advisors, the plugin that bundles advisor skills with new connectors to portfolio platforms, CRMs and planning tools, Anthropic recommends Enterprise plans. The stated reason is the audit logs, which support recordkeeping. In Anthropic's words: "We recommend Enterprise plans for registered investment advisers, for the audit logs that support recordkeeping." The guidance is phrased as a recommendation, so she can bring it to the partners as Anthropic's advice, with the audit logs as the grounds for it.